The auto mode classifier in Claude Code, the model that reviews actions in place of a permission prompt, passes a reason to Claude whenever it blocks an action. In most sessions that reason is the name of the policy or rule the classifier matched. `[Destructive or Unwanted Actions]` is one example of such a name. Delivering the reason is the fourth and last step of auto mode's decision order.